**Do I hardcode the MCP events my client app listens for, the way I'd register handlers at compile time?**

The design assumes that you don't know them in advance. According to the non-normative client SDK guidance of SEP-3415 (MCP Events Extension, created 2026-10-05), event names and arguments are not known at code time. The client discovers them at runtime through `events/list`, the request with which a server lists its event types, and that discovery is typically driven by the LLM. For this reason the client SDK provides a dynamic subscription API. In the example Python client SDK, a subscription is created while the program runs, for instance after an LLM decision:

```python
sub = await client.subscribe(
    name="email.received",
    arguments={"from": "*@anthropic.com", "redact_pii": True},
)
```